**A `NameError` after a clean type check in anthropic-sdk-ruby**

Code in the anthropic-sdk-ruby repository can pass type checking and still crash with `NameError` at run time. One cause documented in the repository's CLAUDE.md is a call to `T.let`, `T.cast`, `T.unsafe` or `T.must` inside `test/`, `examples/` or `lib/`. Type checking accepts those calls, but `sorbet-runtime` is never loaded by the `anthropic` gem, so they fail on execution. Contributors therefore confine Sorbet's `T.*` helpers to `rbi/`.